Which release of Claude Code suits Claude in Amazon Bedrock on the `bedrock-mantle` endpoint? The answer is the latest, rather than any particular numbered version. A developer setting up a machine to use Claude Code with Amazon Bedrock can bring the tool current with one command, `claude update`.

```bash
claude update
```